An engineer on a provider's operations team wants to change how the contract-question assistant lays out its plan before it starts reading. She sees scripts, agent definitions and server code, and doesn't know which file controls the sequence of steps.

The file she needs is `SKILL.md` in `skills/contracts`, the Contract Reasoning skill of Anthropic's experimental Claude for Healthcare plugin. It holds the whole flow in one file, and the session the user talks to runs it. The stages, in order, are bootstrap, plan, scope, sweep, triage and the chat answer. The plan stage contains the flow's one confirmation pause, where the session waits for the user's go. The sweep is the pass that reads the contracts. To understand run behavior she reads `SKILL.md`, and to change it she edits the same file.